**How do I invoke policy-monitor in the ai-governance-legal plugin? Is there a flag for the mode?**

The command is `/ai-governance-legal:policy-monitor`, and the argument decides the mode. With no argument, with `--sweep`, or when a schedule triggers it, this skill from Anthropic's claude-for-legal repository runs in sweep mode, scanning saved outputs against the AI policy. If you pass a description of a proposed AI practice, it runs in direct query mode and checks that one practice. The skill's own examples show one call of each kind:

```
/ai-governance-legal:policy-monitor
/ai-governance-legal:policy-monitor "We want to use AI to automatically flag expense reports for review"
```

The first line starts a sweep, and the second starts a direct query about an expense report tool.